**Troubleshooting order when SDK debug output never reaches my custom logger?**

*Warnings arrive, debug lines don't. Anthropic TypeScript SDK with pino.*

A message has to pass two filters, so inspect them in sequence.

1. **The SDK's `logLevel` option.** It decides which messages get sent to your logger at all. The default is `'warn'`, so set it to `"debug"`.
2. **The logger's own level.** It can hide more of what it receives. Pino defaults to `"info"`, which hides debug messages.

```typescript
import pino from "pino";

const logger = pino({ level: "debug" });

const client = new Anthropic({
  logger: logger.child({ name: "Anthropic" }),
  logLevel: "debug"
});
```

With any other logging library, check its level in the same way.